**Q: Which navigation links can a FHIR search Bundle carry, and are any of them conditional?**

Five link relations appear in the pagination reference of the fhir-developer skill in Anthropic's Claude for Healthcare plugin. A relation is the label in the `relation` field of each object in the Bundle's `link` array. `self` is the current page URL, `first` is the first page, and `last` is the last page. The other two come with conditions: `previous` points to the previous page if you are not on the first page, and `next` points to the next page if more results exist. A `next` link looks like this:

```json
{
  "relation": "next",
  "url": "https://fhir.example.org/Patient?name=Smith&_count=10&_offset=10"
}
```